# Design note: rolling out Claude Tag in three rings

Claude Tag lets people in a Slack workspace tag Claude like a colleague, on Team and Enterprise plans. The recommended rollout sets the organization's spend ceiling once and then proceeds a channel at a time, at the pace teams ask for it.

**Ring one** is a single pilot channel that the admin team itself lives in, so the people responsible notice every quirk firsthand. **Ring two** is one team doing real work in its channel under its own instructions. **Ring three** is everyone who asks, by which point budgets and habits are routine.

Ring one opens with a day-one checklist whose order matters: pair the workspace, connect GitHub and the other tools by creating Claude Tag's own account in each, fund usage and launch and set limits, decide who may use it through the `Who can tag Claude` row on the Claude Tag page, bind the pilot channel's access, write the pilot channel's instructions, and run one test task.

Two of those items shape the pilot channel directly. For access, elevated credentials stay on private-channel scopes. For instructions, the text is written on day one and addresses tone, scope, what routes to a human, and what never to touch. A reporting channel might use:

```text
Keep answers short and cite the dashboard you used. Only take on reporting questions for this team. Route anything about customer contracts to a human. Never touch production configs.
```

If the pilot should hear from Claude Tag only when someone tags it, set `How Claude participates` to `Only when @-mentioned`.

Ring two waits until the first week's checks are uneventful. Those checks are spend by channel on the Usage page, scheduled work on the Activity page, or asking Claude Tag in the channel what it has been working on.